An operations lead at a logistics company hears scattered complaints that Cowork's tool calls sometimes fail. She has been tallying them in a spreadsheet from chat messages and still can't say which tools people use most or which ones break.

Cowork monitoring gives her measured data. On Team and Enterprise plans, Cowork can export events through OpenTelemetry (OTel) to a collector that her organization runs. Analyzing the tool result events in that export shows the most frequently used tools, success rates, average execution times, and error patterns.

An admin enters the collector URL as the **OTLP endpoint** under **Organization settings > Data and privacy > Monitoring**, saves, and starts a new session, because Cowork loads settings at session start. Sessions on a user's computer need Claude desktop app version 1.1.4173 or later. The text of a failed tool's error message is covered by the `toolDetails` content capture category.